**What URL identifies GitHub Actions to Anthropic's federation?** I'm about to add an issuer to our Terraform. Anything to check before I apply?

The issuer resource looks like this, and its signing keys come from OIDC discovery:

```hcl
resource "anthropic_federation_issuer" "github" {
  name       = "github-actions"
  issuer_url = "https://token.actions.githubusercontent.com"
}
```

Before applying, find out whether your Anthropic organization already has an issuer for GitHub Actions. If it does, don't create one. Import the existing issuer into Terraform and set `name` to the name it already has, in place of `github-actions`. Then look at the federation rules that rely on it. When the issuer backs a rule with the `org:admin` scope, make any later change to the issuer in the Claude Console.